Claude's consumer products, such as Claude Free, Pro and Max, give users three ways to manage their conversation history. A user can delete an individual conversation, rename an individual conversation, or delete several conversations at once. The same applies when accounts on those plans use Claude Code. Commercial products such as Claude for Work and the Anthropic API are covered by separate instructions.